An operating system asks for an administrator password when elevated rights are needed and afterward drops back to standard permissions. Anthropic proposes the same pattern for AI agents: raise access only for a task that demands it, restore baseline permissions once the work is complete, and log every change in privilege. In Anthropic's guide "Zero Trust for AI agents", this is dynamic privilege adjustment based on task requirements, the privilege scoping capability for Enterprise, the tier most organizations should aim for.